The agent runtime appears on the week-one request list in Anthropic's article "Don't let infrastructure slow down your agent build." The request is for a place to run the agent, usually a sandboxed container, plus the agent harness and the infrastructure that starts and manages runs. Platform and security teams are its usual owners. The security review of the sandbox and of its outbound network access is what can slow it down.